**Q: I've pushed the Docker image for the Long-Horizon Coding Agent Demo. As I understand it, creating the AgentCore runtime is a one-time step. Correct?**

Correct. In anthropics/riv2025-long-horizon-coding-agent-demo, `make create-runtime` creates the AWS Bedrock AgentCore runtime and is marked as first time only. Its output includes an `agentRuntimeId`. Copy that value into your local config file, `Makefile.local`, under the name AGENT_RUNTIME_ID. After that, update the runtime environment with a second target:

```bash
make create-runtime
# Copy the agentRuntimeId from the output into Makefile.local as AGENT_RUNTIME_ID
make update-runtime-env
```

The runtime ID is needed once more during GitHub setup, where it becomes the value of the Actions variable `AGENTCORE_AGENT_ID`.